The builder of a home-brewing knowledge assistant connects Claude to MCP tools and server tools. After a turn stalls with no token, he wonders which leftover pieces of the assistant's reply can stay when he appends a new question.

Resumable Messages, in beta on Claude Platform under the header `resumption-2026-10-08`, requires two cleanups before a new `user` message follows an unfinished turn. First, delete any `server_tool_use` or `mcp_tool_use` block that lacks a result, unless that call is a skipped one. Second, delete any `connector_text` block that has neither a tool call nor a `fallback` block after it.

Calls that did get a result remain, as do skipped calls. His own tools follow a different rule: each `tool_use` block that isn't skipped needs a `tool_result` at the start of the `user` message.